**Reserving a Claude apps gateway upstream for certain developers**

To restrict one upstream of the Claude apps gateway to particular developers, the upstream can name the IdP (identity provider) groups allowed to use it. Developers outside the named groups are not sent there, and this stays true during failover too. The field that holds these names is a list called `groups`. It is optional, and Claude Code version 2.1.314 introduced it.